**Is there a way to label a Claude Managed Agents session and attach things to it when it starts? I'm on the Python SDK.**

Both are arguments to `client.beta.sessions.create`. Use `title` to name the session and `resources` to list what gets mounted into it. The same call references an existing agent by ID and version and an existing environment by ID. Below, `agent` and `environment` are the objects returned by `client.beta.agents.create` and `client.beta.environments.create`:

```python
import os

session = client.beta.sessions.create(
    agent={"type": "agent", "id": agent.id, "version": agent.version},
    environment_id=environment.id,
    async_tools={"type": "enabled"},
    title="Code review session",
    resources=[
        {
            "type": "github_repository",
            "url": "https://github.com/owner/repo",
            "mount_path": "/workspace/repo",
            "authorization_token": os.environ["GITHUB_TOKEN"],
            "checkout": {"type": "branch", "name": "main"},
        }
    ],
)
```

A session cannot start without an agent that already exists, so create the agent first.